File upload and download requests made from a `limited` cloud sandbox in Claude Managed Agents (beta) return 404 when the key is owned by an organization other than the session's. The rest of the Files API answers such a key with 403. So do the Messages API, the Message Batches API, the Models API and similar endpoints. These errors come to sandboxes in stages from December 14, 2026.